How low may an eval score go when a Claude API application is made faster? If the owner has agreed to lose some quality and named a minimum, that number is the floor. If they agreed but named nothing, the eval's passing score takes its place. If they said nothing about quality at all, the score must be no worse than today's, apart from noise. The threshold chosen this way is the quality bar for any latency change that can alter answers.